**We're an AWS shop starting a new Claude project, and I see both Amazon Bedrock and Claude Platform on AWS. Did one replace the other, and how do I pick?**

Neither replaced the other; the two coexist, and the choice depends on what you need. Pick Claude Platform on AWS when you want AWS-native IAM access control and AWS billing together with full Anthropic API parity. Anthropic operates that service, and it matches the first-party Claude API on the same day, apart from some per-feature exceptions. Pick Amazon Bedrock when what you need is Bedrock's own ecosystem. Bedrock is run by AWS, has release schedules that vary and offers a subset of features, so weigh that against what its ecosystem gives you.